`~~CI/CD` is the placeholder for the CI/CD category in the Engineering plugin of the anthropics/knowledge-work-plugins repository, standing for the CI/CD tool that the user connects. It is the only one of the plugin's seven connector categories with no included MCP server; the "Included servers" column in CONNECTORS.md shows a dash for it. The plugin lists four options that a user can connect: CircleCI, GitHub Actions, Jenkins and BuildKite.